**Tide tables are open, the crew roster is locked**

A ferry operator's developer wants Claude to consult two services in the operations channel. The tide table API answers anyone, while the crew roster API rejects callers that don't present a password. His first plan is to put both hostnames on the same allow list.

In a Claude Tag Bundle, authentication decides the tool. The tide service needs no credential, so it gets a domain entry, a rule that names the host and carries the `allow` action. The roster service needs a password, so it gets a credential in the Bundle instead; the same applies to a service that needs a key.

He doesn't have to add a second rule for the roster host, because requests that a credential matches need no domain entry. The Claude Tag API that manages these entries is in beta (header `experimental-claude-tag-2026-10-21`) and available to Claude Enterprise organizations only.